A freelance search consultant checks results for a dental-software client every month, but he types slightly different questions each time. He can no longer say whether the results changed or only his questions did.

He needs a query panel, a defined set of search queries used for tracking. The `ai-search-query-panel` skill designs one. It belongs to AI Search & SERP, a plugin by Automations.app on the Claude marketplace. The panel that it designs is versioned and reproducible, the two properties that his monthly improvising lacks. It is meant for tracking AI answer presence, citations, and traditional SERP (search engine results page) observations. The tracking runs across search intents, the different purposes that people have when they search, so the design is not limited to one type of question.